**Q: I'm new to the Claude marketplace and came across something called Third Bridge. What is it for?**

Third Bridge is a plugin listed in the Claude marketplace on claude.com, where it carries the tagline "Expert-led enhanced insights". Its purpose is to bring context and insights from industry experts into financial and business analysis. In Third Bridge's own words, the plugin lets you "incorporate critical context and trusted insights from industry experts as part of your financial and business analysis." The expert material comes from Third Bridge's Library of content and data, which the plugin queries. The marketplace listing for Third Bridge includes an "Add to Claude" link.